`use_cache` and `response_inclusion` are optional parameters of the Claude API's web fetch tool that exist only in later tool versions. `use_cache`, which controls whether cached content may be returned, requires `web_fetch_20260309` or later. `response_inclusion` requires `web_fetch_20260318` or later. The version is selected through the tool's `type` field:

```json
{
  "type": "web_fetch_20260309",
  "name": "web_fetch",
  "use_cache": false
}
```